`WorktreeCreate` is a Claude Code hook event that fires when a worktree is being created via `--worktree`, via `isolation: "worktree"`, or for a background session. A hook, meaning a user-defined handler that runs automatically, on this event replaces the default git behavior. Its counterpart, `WorktreeRemove`, fires when a worktree that a `WorktreeCreate` hook created is being removed.